**Q: We're a single school, not a whole district. Can we still get a Claude for Teachers organization, and can I apply from my personal email?**

A single school can apply, because US K-12 schools and US K-12 districts both qualify for a Claude for Teachers organization. A personal email won't work, though. The applicant has to meet two requirements: they must be authorized to set up technology for the school or district, and they must apply with a school or district email address. If you don't have that authority yourself, find the administrator who does and have them submit the application from their school address.